**When the status number is not enough**

Gabriel's nightly job at a news agency uploads revised skill files to the Claude API. One morning the log says only "400". His script records the HTTP status and discards the response body, so he cannot tell which problem occurred.

For the beta Create Skill Version method (`POST /v1/skills/{skill_id}/versions`), the method-specific errors are identified in the response body by the value of `error.details.error_code`. Five of these codes share HTTP status 400, among them `storage_quota_exceeded` and `organization_on_hold`, so the status alone cannot separate them.

Gabriel changes the script to parse the body and log `error.details.error_code` next to the status. He also keeps a fallback branch, because this method, like any Claude API method, can return the general HTTP errors in addition to its own listed codes.